A travel-booking company runs services in several languages, and each already has an HTTP client configured the way its team likes. A developer adding Claude-written itinerary summaries has been hand-building API requests just to keep using that client.

The Anthropic SDKs make the workaround unnecessary, because you can replace the HTTP client when you create the SDK client. The setting's name depends on the language:

| SDK | Setting |
| --- | --- |
| Python | `http_client` |
| TypeScript | `fetch` |
| C# | `HttpClient` |
| Go | `option.WithHTTPClient()` |
| Java | `ClientOptions.builder().httpClient()` |
| PHP | `requestOptions: ['transporter' => $httpClient]` |

In the company's Go service, for example, the developer supplies the client through `option.WithHTTPClient()` at creation, and the PHP storefront passes it as `transporter` inside `requestOptions`. Ruby is the exception: that SDK doesn't offer this replacement, and `Anthropic::Client.new` takes a `proxy` option.